**How does the policy lookup skill in the Claude for Nonprofits plugin know where our AI policy is? Do I upload it somewhere?**

Start by saving the signed policy in a place staff can already reach, such as a shared Drive folder or your intranet. The first time a person asks a policy question, Claude asks where the policy lives. They either point it at the document through a connector or drop the document into the chat. If memory is on, Claude remembers it for next time. An Owner can spare staff that first step by adding a line naming the document under Organization settings > Organization and access > Organization instructions. The plugin is installed by default for verified nonprofits and needs Skills and Cowork turned on for the organization.